**People often come back to our tool and read only the last message. Can Claude Fable 5.2 announce its plan up front and finish with a summary that makes sense alone?**

Add this to the system prompt:

```text
Before you start, say in a line what you're about to do; brief updates while you work help the user follow along. Close with a short recap that stands on its own (what you found, what you did, and what's next), so a reader who only sees the last message has the full picture.
```

In Anthropic's coding-task tests, Claude Fable 5.2 then wrote a message ahead of its first tool call in every run. The price was roughly 20 percent more output tokens per task. Apply the change to new conversations only, because resuming a stored conversation with a changed `system` can fail the prefix check and return a 400 error.